# Troubleshooting: a computer use run ends because of an image

**Scope:** drivers that subclass `BetaAbstractComputerToolset20260801` (beta) in the Anthropic Python or TypeScript SDK. A driver is your code that operates the desktop for Claude's computer use tool.

**Symptom.** The run stops after the driver returns a `screenshot` or `zoom` image, either immediately or many turns in.

**Cause.** The Claude API rejects any image that exceeds the model's limits, and that rejection ends the run. Nothing in the SDK prevents it, because the toolset neither reads nor resizes images. A late failure can have a second explanation: on a long run, a single request may carry more than 20 images, at which point the API applies a stricter limit to each of them.

**Fix.** Scale images inside the driver, covering `zoom` output as well as full screenshots.

**Side effect to handle.** Shrinking screenshots changes the meaning of Claude's points. Each `coordinate`, each `start_coordinate` and both corners of a `zoom` `region` are pixels in the screenshots you return, and they reach your methods unmodified. Once the screenshot and display sizes differ, the driver has to translate both ways: Claude's points into display pixels, and the reported cursor position into screenshot pixels. With 1280x720 screenshots of a 2560x1440 display, Claude's `[640, 360]` is display pixel `(1280, 720)`.

**Two mistakes to avoid while fixing it:**

- Changing the screenshot size partway through. Pick one size with the display's aspect ratio and hold it for the entire session.
- Treating a scaled `zoom` image as a new coordinate space. After a zoom, Claude continues to send positions in the full screenshot.